Long-form narrative minutes and action minutes are two formats described in the board-minutes skill of the corporate-legal plugin, in Anthropic's claude-for-legal repository. Long-form narrative summarises the substance of the discussion: the questions raised, the information presented and the factors the board considered. It does not quote individuals unless the specific attribution matters legally. Action minutes note only what was presented and what action was taken, and contain no discussion content beyond "the board discussed the matter."